**The per-channel access token cache in Claude Tag**

Claude Tag's access token cache holds the tokens that a connected OAuth 2.0 authorization server issues, and it is kept per channel. A token obtained for one Slack channel is never used for a different channel. Caching also doesn't guarantee a single exchange per token lifetime: your server may still receive more than one grant for the same channel before the earlier access token expires.